The list of files for a Claude Managed Agents (beta) session may be empty, so Python code should check it before reaching for the first entry. In the snippet below, `files` is the result of `client.beta.files.list(scope_id=session.id, betas=["managed-agents-2026-04-01"])`. When it has data, the first file's ID is passed to `client.files.download`, and the returned content is stored at `/tmp/output.txt` with `write_to_file`:

```python
if files.data:
    content = client.files.download(files.data[0].id)
    content.write_to_file("/tmp/output.txt")
```